**How an MCP server announces that a webhook subscription is over**

When authorization behind a webhook subscription is revoked, or the subscription ends for another reason, the server can say so at the callback URL. The MCP Events extension (SEP-3415, Final, created 2026-10-05) defines a control message for the case, and receiving it means the server no longer holds the subscription.

```
{"type":"terminated","error":{"code":...,"message":...,"data":...}}
```

The nested `error` has three fields: `code`, `message` and `data`. Named after its `type` value, the message is known as the `terminated` envelope.